AgentPhone offers two ways to place voice calls from Claude. A call can use a built-in AI that holds the conversation, or it can be driven by the user's own webhook, an endpoint the user runs. AgentPhone also provides full transcripts. The connector's call tools include:

```
make_call
make_conversation_call
get_call
list_calls
```